# How Claude Code binaries are signed on each operating system

Every Claude Code release publishes a `manifest.json` file listing SHA256 checksums for the platform binaries, and from release `2.1.89` onward that manifest has a detached signature made with an Anthropic GPG key. Where the operating system supports it, the binary itself also carries a platform-native code signature.

**macOS.** The signer is "Anthropic PBC", and Apple has notarized the binary. Check it with:

```bash
codesign --verify --verbose ./claude
```

**Windows.** The signer name includes a comma: "Anthropic, PBC". Check it in PowerShell:

```powershell
Get-AuthenticodeSignature .\claude.exe
```

**Linux.** Individual binaries have no code signature, so verification depends on how Claude Code arrived. A binary from the native installer, or one downloaded straight from the `claude-code-releases` bucket, is checked against the GPG-signed manifest. With apt, dnf, or apk, the package manager verifies signatures automatically using the repository signing key.

## Using the macOS signature in an allowlist

The macOS signature is also useful when endpoint security software blocks Claude Code. Two values identify the signed program:

| Field | Value |
|---|---|
| Team ID | `Q6L2SF6YDW` |
| Signing identifier | `com.anthropic.claude-code` |

Both the Claude Code CLI and the binary bundled in the VS Code extension are signed with this pair. The Team ID is not unique to Claude Code, since other Anthropic apps such as Claude Desktop use it too.

A rule built on these two values keeps matching after an update. A rule built on a file hash or an exact path can stop working, because the hash changes with every release, and the native installer, Homebrew, and the VS Code extension each place a new version's binary at a new path.